Personal Finance in Claude lets Claude use accounts that a user has linked. If Claude used those linked accounts in a chat and the chat is then shared with a public link (Free, Pro, Max, and Ultra plans), anyone with the link can see any figures from the accounts that appear in the user's messages and in Claude's responses. A chart or artifact that Claude made is visible to them as well, figures included.